**Q: My plugin script only cares about `Write` operations. Can it avoid touching the settings file the rest of the time?**

It can, with lazy loading, which means parsing settings only when they are needed. The plugin-settings parsing guide in the plugin-dev toolkit for Claude Code (anthropics/claude-plugins-official) reads stdin first and runs quick checks that involve no file I/O:

```bash
#!/bin/bash
input=$(cat)

# Quick checks first (no file I/O)
tool_name=$(echo "$input" | jq -r '.tool_name')
if [[ "$tool_name" != "Write" ]]; then
  exit 0  # Not a write operation, skip
fi

# Only now check settings file
if [[ -f ".claude/my-plugin.local.md" ]]; then
  # Parse settings
  # ...
fi
```

When `tool_name` is anything other than `Write`, the script leaves with `exit 0`. Only a write operation reaches the lines that check for `.claude/my-plugin.local.md` and parse it.